**Q: We route model traffic through an LLM gateway. How do I make Claude Code send its Claude Models on Google Cloud (Anthropic managed) requests there, and should my URL include the endpoint path?**

Set the optional variable `ANTHROPIC_GOOGLE_CLOUD_BASE_URL` to the gateway's address. Normally Claude Code assembles a base URL from your project, location, and workspace ID, and this variable replaces that URL.

Leave the endpoint path off, because Claude Code adds the API path, such as `/v1/messages`, to the URL you supply. With this variable set, `ANTHROPIC_GOOGLE_CLOUD_WORKSPACE_ID` is no longer required, while `CLAUDE_CODE_USE_ANTHROPIC_GOOGLE_CLOUD` must still be `1`.